Samuel, a computer science student building a meeting recorder for his final project, writes a class to receive meeting events. The compiler refuses to create an object from it and reports that the class is abstract.

The `zoom-meeting-sdk-windows` skill traces abstract class errors to missing virtual method implementations, meaning interface methods that the class has left undefined. The skill is part of the partner-built Zoom plugin for Claude in the GitHub repository anthropics/knowledge-work-plugins. Its file `references/interface-methods.md` lists the virtual methods that the Zoom Windows Meeting SDK requires and explains how to avoid these errors. The counts are:

- Auth: 6 methods
- Meeting: 9 methods
- Custom UI: 13 methods

Samuel should compare his class against the matching list and implement every method it lacks. For his meeting listener, that means all 9 Meeting methods.